`MediaRecorder.start(timeslice)` run as one long session should not be relied on for standalone browser microphone chunk uploads to Zoom Scribe, according to the Scribe troubleshooting guide in the partner-built Zoom plugin (anthropics/knowledge-work-plugins). The guide's preferred fix is to rotate the recorder per chunk: start the recorder, record one chunk window, stop the recorder, upload that blob, and then start a new recorder for the next chunk.